**Need the exact variable names that make `ant` target the Anthropic-managed Claude models on Google Cloud. Flags too, if any.**

The platform is Claude Models on Google Cloud (Anthropic managed), and Anthropic's `ant` CLI takes two settings for it, a project and a workspace ID:

```sh
export ANTHROPIC_GOOGLE_CLOUD_PROJECT="<project>"
export ANTHROPIC_GOOGLE_CLOUD_WORKSPACE_ID="<workspace-id>"
ant auth status
```

The matching flags are `--google-cloud-project` and `--google-cloud-workspace-id`. Skip `ant auth login`, which doesn't apply on this platform.

These settings aren't first in line. The CLI takes the first credential that matches, and an API key, an auth token, a profile named by `--profile` or `ANTHROPIC_PROFILE`, and Workload Identity Federation variables are all checked before the Google Cloud settings. The `ant auth status` call above shows which source won.